Ask the people who manage your parent organization, or reach out to your account team: those are the options for a Claude Console organization that sits under a Claude Enterprise parent and lacks Enterprise Frontier Safeguards. Such an organization has no Compliance API switch of its own in Claude Console. Enablement happens at the parent and flows down to every claude.ai and Claude Console workload organization beneath it. Each tenant has a single parent, which handles identity, SSO and SCIM centrally, and the workload organizations under it are called linked organizations.